**Far below the strict tool limit, still rejected for complexity**

*I believed the count of `strict: true` tools was all that mattered for Claude structured outputs. I'm nowhere near 256, and the Claude API still says my schemas are too complex. How is that possible?*

The tool count is only the explicit limit. The API compiles your JSON schemas, and more complex ones take longer, so it also applies internal limits to the size of the compiled result as protection against excessive compilation times.

Compiled size can grow out of proportion to what you wrote. Optional parameters, union types, nested objects, and the number of tools interact, and together they can make the result disproportionately large. A request can thus satisfy the explicit limit on strict tools and still exceed the internal ones. The remedy is to reduce your schemas' complexity.